A team lead at a logistics startup is writing an onboarding checklist and wants a line telling new hires how to switch on whatever makes repeated context cheaper in Claude Code. He cannot find the step.

No such step exists. Prompt caching, the reuse of request content that the API has already processed, is handled by Claude Code automatically unless a user disables it.

The checklist is better spent on a warning. Some actions invalidate the cache, and the next response is then slower and more expensive while the cache rebuilds. Examples include switching models, changing the effort level on most models, turning on fast mode, connecting or removing an MCP server, enabling or disabling a plugin, compacting the conversation and upgrading Claude Code. The cost is a one-time turn, after which the new content is cached. Most of these actions can be avoided in the middle of a task.